A fitness-tracker company is about to release a smart scale, and its help desk will soon see questions that fit none of today's queues. The developer who maintains the Claude-based ticket router wants to know how long the new queue will take to become dependable.

Adaptation speed is the success criterion that answers this. It measures how quickly Claude adapts to new categories or to changing ticket patterns.

The test is to introduce new ticket types, here smart-scale pairing and calibration questions, and measure the time until the model reaches satisfactory accuracy on them. More than 90 percent is one example of a satisfactory level. The target is adaptation within 50–100 sample tickets. If scale tickets are still being misrouted too often after 100 samples, the router has missed this benchmark for the new category.